# Worked Example: Planning a Room-Booking Form with MCP Apps

A developer maintains a Model Context Protocol server with a tool that books meeting rooms. She wants users to pick a room and time on an interactive form. MCP Apps, the extension described in SEP-1865 (created 2025-11-21, Final status), covers this case. Her planning follows the design as accepted there, and she checks the current specification for later changes.

**Format.** Her company already hosts a booking web app, and embedding it by URL looks like the least work. SEP-1865 agrees that external URLs are one of the easiest content types for servers to adopt, yet it deferred them from the first version because of model visibility, the review process and the inability to take screenshots of the content. The `externalIframes` capability may effectively support them. She writes the form as HTML (`text/html;profile=mcp-app`), the one content type in the initial version. HTML was chosen for its universal support and familiarity, for having the simplest security model (the standard iframe sandbox), and for allowing previews through tools such as html2canvas. It also suffices for most observed use cases and gives future extensions a clear baseline.

**Messaging.** The form talks to the host application in MCP's JSON-RPC. This reuses existing MCP type definitions and SDKs, and it offers capabilities such as timeouts and errors.

**Approval.** When the form triggers the booking tool, the call is UI-initiated. A host can require the user's explicit approval for such calls, so she does not assume that the booking goes through the moment the button is pressed.

**Starting code.** She studies the two reference implementations: Olivier Chafik's prototype in the modelcontextprotocol/ext-apps repository, and the MCP-UI client and server SDKs, which support the patterns in the spec.